**Replacing the deprecated `id` on delete responses and webhooks (C#)**

Reading `id` from a delete response, or `data.id` from webhook event data, means relying on a field that the Anthropic C# SDK began deprecating on 2026-12-14 in version 13.21.0. The deprecation on delete responses spread in stages, reaching Claude Tag on 2026-12-18 (13.23.0) and further delete responses on 2026-12-21 (13.24.0). The replacements are fields named after the resource. Delete responses use names like `message_batch_id`, `skill_id` and `telemetry_destination_id`, while webhook event data uses names like `session_id`.